**I maintain an open-source library. How should I get ready for all the AI-found bug reports people keep warning me about?**

Publish a `SECURITY.md` file. Anthropic's article "Preparing your security program for AI-accelerated offense" advises open-source maintainers to use it to state who to contact and what reporters should expect once they make contact. Anthropic expects AI-assisted scanning to bring maintainers more vulnerability reports than before, some valuable and some automated noise. A clear intake process, it says, helps you tell the two apart and signals to good-faith reporters that their effort will not be wasted.